Halfway through linking Notion for her marketing agency, Dana stops at a form and messages a coworker: which value goes where, and does she need to type in a web address for Notion?

She is looking at the connect form for Claude Tag's Notion connector, reached from **Organization settings > Claude Tag > Claude's connectors** by clicking **Add** and selecting **Notion**. It has two fields to fill:

| Field | Value |
| :- | :- |
| Claude's integration secret | The internal integration secret from Notion |
| Allowed websites | `api.notion.com` (preset) |

Dana supplies the secret, which comes from an internal integration created in Notion with the campaign pages shared to it. The address needs no typing, since `api.notion.com` is preset. She then clicks **Connect**, keeping in mind that a first Notion credential saved from this tab is on in every workspace and channel immediately.